**Does Anthropic's Zoom plugin have anything like an FAQ for REST API problems?**

Yes. The partner-built Zoom plugin in Anthropic's knowledge-work-plugins GitHub repository has a rest-api skill, and that skill includes a troubleshooting file titled "Forum-Derived Top Questions (REST API)". The file describes itself as a checklist of the most common forum questions for Zoom REST API integrations. It opens with routing questions to ask first, then covers token and scope errors, migration to Server-to-Server OAuth, webhooks, and recordings and transcripts. For migration, webhooks and recordings, it pairs the common asks with an answer pattern. The path in the repository is `partner-built/zoom-plugin/skills/rest-api/troubleshooting/forum-top-questions.md`.